**Figma and Claude: from mockup to working software**

Figma is the collaborative design and development platform where teams create digital products, from initial concepts to shipped experiences. Anthropic's case study of the company describes it as a large North American software company that uses the Claude Platform, with Claude powering a product called Figma Make.

One problem behind the work is the handoff, the point at which a design passes to a developer to be built. Alex Mullans, a product manager at Figma, said: "The traditional handoff between design and development creates friction." He described a back-and-forth in which the developer returns with something that doesn't match the original vision. According to the case study, Figma's collaborative platform brings design and development closer together to maintain craft and quality throughout the process.

Figma integrated Claude into two products that turn ideas into code-backed software. The first serves designers working in Figma Sites, who can add interactivity to website designs they already have. They select elements and type a natural language prompt, and Claude generates code while preserving the details of the original design.

The second is Figma Make, which creates interactive prototypes or apps. A user starts either by typing a prompt that describes what they want or by copying mockups from Figma Design. Claude then turns that input into a fully functional prototype with complex logic, animations and responsive behaviors.

Figma Make depended on code generation reaching a certain quality. The Figma team identified Claude Sonnet as its breakthrough moment, the point when code generation became good enough to enable its vision for the product. The case study gives no version number for that Sonnet model.